`userProfileId` in Java, `userProfileID` in PHP and `UserProfileID` in C# and Go are SDK spellings of the `user_profile_id` query parameter, which limits a platform's poll for Enterprise Frontier Safeguards (EFS) Safety Cases to one customer's user profile ID. The filter can miss a Safety Case. To check, the platform lists Safety Cases without the parameter and matches `transcripts[].user_profile_id` (Java: `transcripts[].userProfileId`; PHP: `transcripts[].userProfileID`; C#, Go: `Transcripts[].UserProfileID`).